**Worked example: starting a session, then resuming it from S3**

A developer using the Claude Agent SDK for Python wants a conversation saved in S3 so that a later run can continue it. She uses `S3SessionStore`, the S3 reference implementation of the `SessionStore` protocol, from her own copy of the file at `my_project.stores`. The adapter is reference code and does not come with the package.

Her first step is `pip install claude-agent-sdk boto3`. She lists `boto3` herself because `claude-agent-sdk` does not depend on it.

Next she arranges permissions. The adapter requires `s3:PutObject`, `s3:GetObject`, `s3:ListBucket` and `s3:DeleteObject` on the bucket/prefix, so she grants all four for the `my-claude-sessions` bucket.

The script has one function for the first run and one for a later run:

```python
import anyio
import boto3

from claude_agent_sdk import ClaudeAgentOptions, ResultMessage, query
from my_project.stores import S3SessionStore

store = S3SessionStore(
    bucket="my-claude-sessions",
    prefix="transcripts",
    client=boto3.client("s3", region_name="us-east-1"),
)


async def first_run() -> None:
    async for message in query(
        prompt="Hello!",
        options=ClaudeAgentOptions(session_store=store),
    ):
        if isinstance(message, ResultMessage) and message.subtype == "success":
            print(message.result)


async def later_run() -> None:
    async for message in query(
        prompt="Continue where we left off",
        options=ClaudeAgentOptions(
            session_store=store,
            resume="previous-session-id",
        ),
    ):
        ...


anyio.run(first_run)
```

Nothing in `first_run` uploads anything explicitly. Setting `session_store` on `ClaudeAgentOptions` is enough for messages to be mirrored to S3 automatically.

In `later_run`, two options work together: `session_store` names the store that holds the transcript, and `resume` carries the ID of the earlier session. She replaces `"previous-session-id"` with the real ID and calls `anyio.run(later_run)` when she wants to continue.